**The ORTEX Plugin for Claude: What It Covers**

ORTEX is a plugin in the Claude marketplace that brings ORTEX's proprietary stock and financial data inside Claude. The company ORTEX makes it, and the marketplace files it under three categories: Finance, APIs and Finances.

Short-interest data leads the offering. Short interest describes how heavily a stock is shorted, and the plugin supplies that measure together with three companions: what the stock costs to borrow, days to cover, and the shares left to borrow. The ORTEX short score comes alongside these figures.

The data extends past short selling into several other areas:

- options data
- stock scores and peers
- fundamentals
- prices
- earnings and macro calendars
- US Congress trades
- ETF data

A person researching one company can therefore find its borrowing cost, its fundamentals and its price among the data of a single plugin, and the calendars add earnings and macro coverage to that picture.

One boundary applies across all of these datasets. According to its marketplace listing, the ORTEX plugin is read-only, and ORTEX never places trades. The plugin's role is to put market information in front of Claude and its user, and executing an order is outside that role.